A data engineer at a publisher loads per-person Claude spend into a warehouse, but her job only ever captures the first batch of rows. She tried sending `page=2`, treating it as a page number. On the Claude API's Get Cost By Dimension endpoint, the `page` query parameter takes an opaque cursor instead: the value of the `next_page` field from the previous response, passed back unchanged.

```http
GET /v1/organizations/analytics/cost?starting_at=2026-09-01T00:00:00Z&group_by[]=actor&page=<next_page value>
anthropic-beta: analytics-usage-cost-2026-08-24
```

Every combination of the grouped dimensions is returned across pages, so following `has_more` and `next_page` gives her the full set. Requests must carry the beta header shown and use an Admin API key or an API key with the `read:analytics` scope. Organizations with HIPAA readiness enabled cannot use the endpoint and receive a 400 error.